`--web` is a flag of `ant beta:sessions connect`, the beta-prefixed Anthropic CLI command that opens an interactive viewer for a Claude Platform session. Adding the flag provides a local viewer for that session. This local viewer comes with rules that govern its URL and its lifetime.

```
ant beta:sessions connect --web
```